**One broken subagent versus an empty fan-out**

Two kinds of failure get different treatment in Anthropic's orchestration-mode example for the Claude API, a Python SDK agent on `claude-opus-5-6` that spreads work across parallel subagents. A single crashing subagent degrades to text of the form `(subagent failed: <ErrorType>: <error>)`, which takes the place of its output while the run continues. A Workflow tool call with nothing usable in it is reported as a tool error: the message "Workflow error: no usable subtasks were provided." returns in a `tool_result` whose `is_error` is true. The empty check sits in `run_workflow`, and the exception handler belongs to its inner function `run_one`.

```python
try:
    return journaled(prompt, lambda: run_subagent(model, prompt))
except Exception as error:
    return f"(subagent failed: {type(error).__name__}: {error})"
```